To get an inbound non-disclosure agreement triaged in Anthropic's claude-for-legal commercial-legal plugin, the entry point is the `/commercial-legal:review` command. When an NDA is detected, that command pulls in a reference skill that rates the agreement GREEN, YELLOW or RED. That skill is `nda-review`, and because it is declared `user-invocable: false`, it is reached through the review command and not called by a user on its own.